ARAG Home Rental is an insurance product for landlords of residential properties in Spain, and the ARAG Spain connector for Claude supports it at launch. It combines unpaid-rent protection with legal assistance. That assistance concerns tenancy disputes, property-damage claims, repair and maintenance services, neighbours, owners' associations and other landlord-related issues. Cover, limits, deductibles and exclusions are subject to the General and Particular Conditions.